Why can pinging a 5-minute prompt cache beat paying for the 1-hour cache? On Claude Fable 5.1 the answer lies in pricing: writes carry the standard multipliers, but a read is billed at only 0.025 times the input rate. Periodic `max_tokens: 0` calls that re-read the prefix, called keep-alive requests, therefore add up to less than the 1-hour write premium. The ordering flipped in Anthropic's measurements once pauses lasted 45 minutes, where the premium was the smaller cost.